A volunteer who maintains an animal shelter's donation page sees a payment fail. Stripe has returned a terse message, and she has no idea what went wrong or what to change in the code.

The Stripe plugin for Claude has a command for this, `/explain-error`. She types the command followed by the Stripe error code or message that she received:

```
/explain-error <Stripe error code or message>
```

According to the plugin's listing in the marketplace on claude.com, the command returns three things: a plain English explanation, common causes and remediation code, meaning code aimed at fixing the problem. Either the error code or the message can follow the command. The listing also counts error explanation among the plugin's key features and says the code examples come in the user's programming language.